**Remove from allowlist** takes one extension off a Claude organization's desktop extension allowlist on Team and Enterprise plans. In **Organization settings > Connectors**, open the three-dot menu on the extension's row and select it. For an extension that the organization uploaded, select **See details** first. Lifting the restriction as a whole is a different action: turning off the **Limit the desktop extensions that your team can install on their desktop.** toggle lets members install any extension again.